**Putting an issue tracker and a wiki on the same tunnel**

Two MCP servers on one Claude Enterprise MCP tunnel, say one for an issue tracker and one for a wiki, call for two custom connectors. To address either server, look up the tunnel domain on the tunnel's page in claude.ai, place the server's route name in front of it, and finish with the path that the server uses. The outcome has the shape of `https://docs.abc123.tunnel.anthropic.com/mcp` and serves as the connector URL.